Two agents are planned for a municipal sports centre. One edits court schedules in an installed desktop program, and the other works in a membership application that runs in a browser window. The developer intends to give both a 4K display on the theory that more pixels help.

For Claude's computer use tool, smaller displays are recommended. General desktop tasks such as the schedule editor suit 1024x768 or 1280x720. Web applications such as the membership system suit 1280x800 or 1366x768. Anything above 1920x1080 is best avoided, since it can cause performance issues.

If a higher resolution turns out to be necessary, the application has to scale coordinates accurately between the screenshots it returns and the real screen. For the second agent, if its task never leaves webpages, the browser use tool is a closer fit than computer use.